To retitle or remove a single chat in a browser, a Claude Free or Claude Pro user first locates it, either in the left sidebar of claude.ai or at claude.ai/recents, where the complete chat history is listed. The next step is to hover over that chat and click the three-dot "⋮" button at the right, then pick "Rename" or "Delete." A deletion goes through only after "Delete" is clicked again in the confirmation prompt.